**Q: Clickable URL in a .docx with the `docx` npm library. How?**

Put an `ExternalHyperlink` inside a Paragraph's `children`. It takes its own `children`, which hold the visible text as a `TextRun`, and a `link`, which holds the web address. The `docx-js.md` tutorial in the resume-generator demo of anthropics/claude-agent-sdk-demos gives this pattern, with the text run set to `style: "Hyperlink"`:

```javascript
new Paragraph({
  children: [new ExternalHyperlink({
    children: [new TextRun({ text: "Google", style: "Hyperlink" })],
    link: "https://www.google.com"
  })]
}),
```

Here the reader sees the word "Google", and the link points to `https://www.google.com`. To adapt it, change `text` to the label you want and `link` to your destination. `ExternalHyperlink` is one of the names imported with `require('docx')`.